Two companies that make warehouse-scanner software have just merged. One side builds on AWS and the other on Google Cloud. Both want an agent that parses scanner logs in a container that they don't have to host, and they need to know whether either side is left out.

The feature that fits is the cloud sandbox in Claude Managed Agents. A developer creates an environment with `type: cloud` once, and each session that references it gets its own isolated, fresh Linux container. Cloud sandboxes are available on three platforms:

- Claude API
- Claude Platform on AWS
- Claude Models on Google Cloud (Anthropic managed)

The AWS group can use Claude Platform on AWS, and the Google Cloud group can use Claude Models on Google Cloud (Anthropic managed). The status is beta on all three platforms, and the required beta header is `managed-agents-2026-04-01`.